Filtering on 12 values of `cost_code` and 9 values of `team` in one Claude Platform usage or cost report fails with a `400` error, because the 21 values pass the total of 20 that a request allows. Within that total, adding a value under an existing key widens the match, since same-key values combine with OR. Adding a different key narrows it, since keys combine with AND. These rules govern the `tags` filter of the Usage and Cost Analytics API, in beta under `analytics-usage-cost-2026-08-24`.